**Q: Claude Tag: "shared among several Claude workspaces." Quickest fix?**

Move the conversation to a Slack channel that belongs to a single workspace, or to a DM with Claude. The refusal, in full "This channel is shared among several Claude workspaces, so Claude cannot respond here.", means the channel spans Enterprise Grid workspaces paired to different Claude organizations, or that Claude Tag couldn't confirm they share one. Changing the guest policy or another scope setting won't lift it. When picking a new channel, avoid one created at the Enterprise Grid organization level, since it counts as shared across workspaces even if only one workspace's sidebar shows it.